**Q: Our chatbot resends a long instruction block to Claude Haiku 4.5 on every turn, so I'm looking at prompt caching. What would writing to the cache and reading from it cost?**

Claude Haiku 4.5 has three prompt caching rates, each per million tokens:

| Operation | Price |
| :---- | :---- |
| 5-minute cache write | $1.25 |
| 1-hour cache write | $2 |
| Cache read | $0.10 |

For comparison, ordinary input on this model is $1 per million tokens, so both kinds of write cost more than base input and a read costs a tenth of it. Keep the $0.10 figure tied to Claude Haiku 4.5, because cache read pricing differs by model. Claude Sonnet 5.6 charges 5% of its base input price, for example. Rates for other models are at https://platform.claude.com/docs/en/about-claude/pricing.